**Sam enrolled on Claude Academy while signed in personally, then brought the same course over from Skilljar on our work account. Will the Admin API list it for us?**

Not on that basis. The Admin API lists only current members' Claude Academy enrollments that count toward your organization, and whichever came first, enrolling on Claude Academy or bringing the course over from Skilljar (the former course site), determines where it counts. Sam enrolled on Claude Academy first, so the enrollment counts toward the account he was signed in to then, his personal one.

He can change that. An enrollment that a member moves from a personal account to your organization counts toward your organization, so it gets listed while he is a current member.